Priyamvada is studying for an algebra exam and has a worksheet of ten problems. Her routine is to paste problem one into Claude, read the answer, paste problem two, and continue down the sheet. She often hits her limit before finishing her evening's study.

Batching is the better approach. When several tasks or questions are related, grouping them into a single message to Claude makes better use of usage limits than sending them one at a time. Math problems are a typical case: all of them can go into one message in place of a separate message for each. Priyamvada can number the ten problems, paste them together, and add one instruction at the top, such as "Show the steps for each problem." The same habit suits any set of similar requests, whatever the subject.